Cyclists send a repair app a snapshot of a worn drivetrain plus a few typed lines about the noise it makes. The developer's pipeline first runs each photo through a separate captioning service and forwards only the caption to Claude Fable 5.2. A product manager also wants an annotated drawing sent back.

The captioning step can go. Claude Fable 5.2 (`claude-fable-5-2` on the Claude API) accepts both text and images as input, so the photo and the rider's note can be given to the model directly.

The drawing is a different matter, because Claude Fable 5.2's output is text. The model can write a diagnosis, a parts list, or step-by-step instructions based on the photo, but it returns no image. Any picture shown to the rider must come from somewhere else in the app.